**Design note: handling failures in a client that uses Resumable Messages**

This note covers a streaming chat client that calls `claude-opus-5-6` on the Claude API with Resumable Messages, a beta feature whose header is `resumption-2026-10-08`. The feature lets a later request continue an unfinished turn by sending a resumption token from an earlier response. Three decisions shape the client's failure handling.

First, the client treats a turn's opening request differently from the requests that follow it. A token arrives only at the end of a response, so a dropped connection on the first request leaves nothing to resume with. That path uses the error recovery steps for streaming messages instead.

Second, the client has a plan for an unfinished turn with no usable token. It can resend an earlier resuming request with its token and blocks and discard the later responses, which works only until that token expires and can run server tools again. It can start again with no token and without the turn's blocks, clearing the turn's output from the display. It can also prepare the turn and send a `user` message after the complete blocks, asking Claude to continue. When the context window is full, the client shortens the conversation and starts again.

Third, the client records the request ID of each response in the turn. Anthropic support takes reports of unexpected Resumable Messages responses by request ID, so a developer who sees a surprising result needs that identifier for the specific response. With the IDs logged per response, the developer finds the one that looked wrong and sends it to support.